Yusuf runs the monitoring stack at a travel booking company and already has dashboards his colleagues check daily. He wants Claude Code usage numbers to flow into a system he runs, where he decides how long they are kept.

The telemetry feature of the Claude apps gateway, which Anthropic introduced on June 29, 2026 as a self-hosted control plane for Claude Code, is built around that arrangement. The Claude Code client stamps a usage metric for every request. The gateway relays each metric over the OTLP protocol to a collector, the service that receives the data.

The customer configures and operates that collector. It sits in the customer's network and follows the customer's retention schedule. For Yusuf, the task is to run a collector and configure it as the destination for the per-user usage the gateway reports.